**How a file stays tied to the resource it created**

Something has to remember that `agents/summarizer.md` corresponds to one particular Claude Managed Agents agent, or each sync would make a new one. For the Anthropic CLI's `ant apply` (2.18.0 or later), that memory is `claude-lock.json`. It lands in the current working directory on the first run, which is why that run should start at the repo root, and it should then be committed. An agent that began life elsewhere (an SDK call, the Console, `ant beta:agents create`) cannot be taken over, so writing a file for it yields a duplicate.